Before each renewal meeting, a customer success manager tries to judge which of his accounts are in good shape and which are slipping. He looks at product usage, counts support tickets, checks NPS results and rereads each success plan, then forms a gut opinion that he finds hard to explain to his director.

The Sales plugin for Claude Cowork includes a skill named `/pipeline-review` that matches this task. It scores account health from four inputs: usage, tickets, NPS and the success plan. He adds the Sales plugin in Cowork and runs `/pipeline-review`. The same plugin carries `/call-summary`, which does a different job: clustering a folder of call transcripts into themes with counts and quotes. Where an admin manages plugins, the Sales plugin may not be available to him yet.